**Checking and switching the model mid-session in Claude Code**

To find out which model is handling your current Claude Code session, run the `/status` command. When you want a different model, use `/model` from the same session. The `/model` command can take an alias, which is a short name that stands in for a model version. This example confirms the current model and then selects the Fable model through its alias:

```text
/status
/model fable
```